Before the Monday meeting, a sales manager named Devon usually clicks through several screens to learn who came in as a prospect, which deals closed and who has been left waiting for a reply. He wants to ask those questions in plain language instead.

Windsor.ai for CRM, a plugin in the Claude marketplace, lets him put them to Claude, which reaches his customer relationship management (CRM) system through Windsor.ai. Its listing names seven things that users can ask about: new leads, leads by source, pipeline by stage, won and lost deals, leads without follow-up, recent appointments and duplicate contacts. Devon could ask which sources his leads came from, then how the pipeline breaks down by stage, then which leads have had no follow-up. The supported CRMs are HubSpot, Salesforce, Pipedrive, GoHighLevel, Zoho CRM and ActiveCampaign.